Cache diagnostics is the Claude API feature to consult when prompt cache reads decline. Because the cache depends on a byte-exact prefix match, a drop in reads points to a difference somewhere in the request, and cache diagnostics locates where the prefix diverged. The routine is to check cache reads after any cache-invalidating change, such as a new `speed` setting or an edited tool definition, and turn to diagnostics if they have fallen.